Running Claude Sonnet 5, Claude Opus 5 or Claude Haiku 5.5 with no thinking takes an explicit setting in the Messages API, because each of them thinks adaptively when the `thinking` field is missing. The setting has one key and allows no others:

```json
{
  "thinking": {"type": "disabled"}
}
```

Check `output_config.effort` on Opus 5 and Haiku 5.5: `xhigh` and `max` cause a 400 error with `"disabled"`, while `low`, `medium` and `high` work. Sonnet 5 has no such restriction. Extended thinking (`"enabled"`) is a 400 error on each of the three.